**Over HTTP, does a stateless MCP response have to be one JSON object, or can I stream progress while the work runs?**

You can stream. SEP-2575, the Model Context Protocol proposal created 2025-06-18, said the response to any HTTP request MAY arrive as an SSE (server-sent events) stream with `Content-Type: text/event-stream` in place of a single JSON object.

What travels on that stream is limited. Notifications, such as `notifications/progress` and `notifications/message`, are the only independent messages allowed, and the final result comes after them. Server-to-client interactions like sampling are not sent there as separate requests. SEP-2575 is preserved as a record of the accepted design, so rely on the current MCP specification for authoritative requirements.